# Lecture notes: intersection, union, and the empty case

Set operations describe how domain lists behave in a Claude Managed Agents multiagent session (beta, header `managed-agents-2026-04-01`). The setting is a session's agent plus one listed agent, meaning an agent in the `predefined_agents` list of `subagents`. Each configures `web_fetch` or `web_search` with either `allowed_domains` (the only reachable hosts) or `blocked_domains` (unreachable hosts), never both on one entry.

Let the session's agent set:

```json
{"allowed_domains": ["example.com", "example.org"]}
```

**Intersection.** Allow lists intersect: every list must cover a host. Suppose the listed agent allows `example.org` and `example.net`. It reaches `example.org` only. Naming `example.net` opened nothing, because the session agent's list does not cover it.

**Union and subtraction.** Block lists add together. If the listed agent sets the following instead, it keeps the session agent's allow list and loses one host inside it:

```json
{"blocked_domains": ["forum.example.com"]}
```

A listed domain covers its subdomains, so the agent still reaches `docs.example.com` and `example.org`, but not `forum.example.com`.

**The empty case.** Suppose the listed agent allows only `example.net`. The combined allow lists now share no domain. The tool is not removed from that agent. Instead, each call fails with a `url_not_allowed` error containing `no domain is permitted`, and the tool description informs the model of the same condition. Keeping each listed agent's `allowed_domains` inside the session agent's `allowed_domains` prevents this.

**Outside the algebra.** Two settings take no part in these operations. `max_content_tokens` on `web_fetch` and `user_location` on `web_search` are not combined across agents.